Holiday code freeze is approaching at an online toy shop, and the engineer who owns its gift-finder has to decide which changes can wait until January. One configuration fragment looks harmless:

```json
{
  "model": "claude-opus-4-8",
  "speed": "fast"
}
```

That pairing could not wait. The `speed: "fast"` setting requests fast mode, and the Claude Platform release notes of October 30, 2026 deprecated fast mode for Claude Opus 4.8 and set November 30, 2026 as its removal date. After removal, they said, requests to `claude-opus-4-8` that set `speed: "fast"` would return an error. For the gift-finder, that meant failed requests in the busiest weeks of the year unless the configuration changed first. The route given for keeping fast mode was a migration to Claude Opus 5.5.